**Troubleshooting: Claude API requests suddenly fail**

*Symptom: HTTP 400, error type `invalid_request_error`, on requests that worked an hour ago.*
Read the message. Text beginning `You have reached your specified API usage limits` means the organization reached a spend limit that it set for itself. Text beginning `You have reached your specified workspace API usage limits` points to a workspace's limit. Either message states when access returns. Waiting works, and raising or removing the limit restores access sooner.

*Symptom: Claude Code gets a 429 with `retry-after`, where you expected a 400.*
This can be normal. Limits on the Claude Code workspace go through a separate check, and requests over that workspace's limit can receive a 429 carrying the header instead.

*Symptom: a 429 from the Messages API that names a rate limit.*
The traffic exceeded requests per minute (RPM), input tokens per minute (ITPM), or output tokens per minute (OTPM) for the model class, and the error says which. Pause for as many seconds as `retry-after` gives, when the header is there. Compare your traffic with the organization's current numbers on the Rate limits page of the Claude Console (platform.claude.com/spending/rate-limits). The Rate Limits API reads the limits from code and can also set workspace limits.

*Symptom: 429 errors right after moving a large workload to another model.*
Suspect a ramp limit, which caps how quickly token usage on a model can grow. A sharp rise in usage can trigger it. Every model has a ramp limit of its own, so shift heavy traffic from one model to another gradually.